A film festival's developer plans to have Claude write synopses for all submissions in one background job, leave the output where it lands, and fetch it two months later when the program goes to print.

That plan fails with the Message Batches API, the Claude Platform feature for asynchronous bulk Messages requests. Results are downloadable for 29 days, counted from the moment the batch was created. Past that point the batch itself can still be viewed, but its results are no longer available for download. The developer should download the synopses once processing has ended and keep them in the festival's own database.

The 29 days also describe how the data is handled. Asynchronous processing requires storage, so data sent through the Message Batches API is retained for 29 days, and the feature is not eligible for zero data retention (ZDR).